**A shell hook that never fires on a Windows machine**

If a Claude Code hook for shell commands works elsewhere but never runs on a Windows computer, check two things: whether Git Bash is present, and whether the hook matches `Bash` alone. Without Git Bash, the PowerShell tool is turned on automatically and no Bash tool is registered, which leaves a `Bash`-only hook with nothing to match. The fix is to widen the pattern to `Bash|PowerShell`.